At a busy hour, Priya's cluster takes minutes to free a node, and machines that finally boot for her team's coding sessions can't join. She had sized the time limit from boot time alone.

In Claude Code self-hosted environments (public beta on Team and Enterprise plans), the orchestrator's `--expected-spawn-seconds` is the server-side lease on each spawn request. The work order, the single-use token a new runner registers with, expires with that lease, so a slower workload can't register. Priya should set it to at least her p99 time from when the orchestrator receives the spawn request to runner registration, counting any wait for platform capacity as well as boot time. Every orchestrator replica must use the same value. If her p99 is 280 seconds:

```bash
claude self-hosted-runner orchestrator \
  --environment-secret-file /etc/claude/environment-secret \
  --hooks-dir /etc/claude/hooks \
  --expected-spawn-seconds 300
```